Search agents and other tool-heavy workloads are where one artifact of running Claude Opus 5 without thinking is most common. The model's visible reply contains what looks like a tool call, but nothing executes, even though the turn ends in the usual way. An agentic loop then carries that text forward in its history, where it affects subsequent turns. The artifact is occasional, and it is known as tool calls as text: the call was written as prose where a structured `tool_use` block belonged.